**GDPR and CCPA/CPRA compared: scope, rights and response times**

Two privacy regimes receive detailed treatment in the `compliance-check` skill of Anthropic's Legal Productivity Plugin (repository anthropics/knowledge-work-plugins): the General Data Protection Regulation (GDPR) and the California Consumer Privacy Act / California Privacy Rights Act (CCPA/CPRA). The table reflects the skill's own summary, which is not legal advice and should be checked against authoritative sources.

| Topic | GDPR | CCPA/CPRA |
|---|---|---|
| Whose data | Individuals in the EU/EEA | California residents |
| Who is covered | The processing organization, regardless of where it is located | Businesses that collect the information and meet revenue, data volume or data sale thresholds |
| Rights | Access, rectification, erasure, portability, restriction, objection | Know, delete, opt out of sale or sharing, correct, limit use of sensitive personal information |
| Response time | 30 days | 45 calendar days for a substantive response |
| Extension | 60 days, for complex requests | 45 days, with notice |

The scope statements differ in structure. The skill's GDPR entry turns on whose personal data is processed, while its CCPA/CPRA entry adds the threshold test.

Under CCPA/CPRA, the right to know covers the personal information that is collected, used and shared. The skill marks two rights as CPRA additions: correcting inaccurate personal information, and limiting the use of sensitive personal information to specific purposes. It also says that a business cannot discriminate against consumers who exercise their rights.

The California timeline contains an earlier step as well. Receipt of a consumer request must be acknowledged within 10 business days.